**`secrets.yaml` entries for the self-hosted Agent Proxy**

`secrets.yaml` is the secrets file of Claude Code's self-hosted Agent Proxy. Each entry is keyed by its id and has `material`, which says where the value is, and `allowed_hosts`, which says where the value may go. On a Linux VM, the entry names the file that holds the token:

```yaml
example-api-token:
  material: file:/etc/agent-proxy/secrets/example-api-token
  allowed_hosts: [api.example.com]
```

In Kubernetes, `material` names the path where the pod mounts the Secret instead, such as `file:/etc/agent-proxy-secrets/example-api-token`.